The values `2026-10-21` and `managed-agents-2026-04-01` both travel as headers in the example request that fetches a Managed Agents agent from Amazon Bedrock through the beta Get Agent (Amazon Bedrock) endpoint of the Claude API. The date `2026-10-21` goes in a string header, `anthropic-version`. The value `managed-agents-2026-04-01` goes in a header typed as an array of `AnthropicBeta`, which is `anthropic-beta`. This endpoint marks both headers as optional.

```
anthropic-version: 2026-10-21
anthropic-beta: managed-agents-2026-04-01
```